An after-school coding club offers its young members a chat helper built on Anthropic's API. Lucía, who manages the club's website, knows the organizers have done the work to meet the child safety and data privacy regulations that apply to them. The only record, though, is an internal file that parents never see.

Keeping it internal falls short of Anthropic's guidelines for organizations serving minors. Compliance with these regulations, of which the Children's Online Privacy Protection Act (COPPA) in the United States is one example, should be clearly stated on the organization's website or in similar public-facing documentation. Lucía can add a plain statement of the club's compliance to the site, in a place visitors can find. The statement accompanies the underlying duty and does not replace it, since actually complying with all applicable regulations remains the club's responsibility.